**Q: Claude Desktop is telling one of my users to install the AWS CLI and sign in again. We use a named profile for Bedrock. Why isn't it logging them in automatically?**

The app can't find the AWS CLI on that device. With named profile authentication (`inferenceBedrockProfile`), Claude Desktop on 3P normally runs `aws sso login` for the user. If `inferenceBedrockAwsCliPath` is unset, the app looks for the `aws` executable on PATH. When it can't find the CLI, it can't run the login, so it tells the user to install the AWS CLI and sign in again.

Named profiles require AWS CLI v2 on each device, so install it if it's missing. You can also set `inferenceBedrockAwsCliPath`, available since 1.13576.0, to the absolute path of the `aws` executable.